Introducing Claude Code across a team brings up two questions. One is how the work is billed on your plan, which falls under costs and usage. The other concerns managed settings and policy for the team's use of the tool, and for that the Claude Code topic to consult is administration.